Updating a GTK interface safely with Zoom Video SDK for Linux frames means moving each frame onto the main thread first. The partner-built Zoom plugin in anthropics/knowledge-work-plugins does this through the GLib main loop: its raw-data pipe delegate (`IZoomVideoSDKRawDataPipeDelegate`) hands the frame pointer over as user data, the queued lambda casts it back to `YUVRawDataI420*`, touches the UI and returns `G_SOURCE_REMOVE`.

```cpp
g_idle_add([](gpointer user_data) {
    YUVRawDataI420* data = (YUVRawDataI420*)user_data;
    return G_SOURCE_REMOVE;
}, data);
```

The function doing the hand-off is `g_idle_add`, called from inside `onRawDataFrameReceived` in the example class `GtkVideoRenderer`.